Dividing total Claude Code costs by the number of pull requests (PRs) in a time period gives cost per PR. Setting session count beside PR count shows how Claude sessions convert into finished work, and comparing token usage patterns with commit frequency tests whether heavy token use correlates with code quality. Developers' confidence in Claude's suggestions can be followed through code edit tool decisions. All four approaches come from Kashyap Coimbatore Murali's Claude Code ROI guide, which holds that Claude Code's built-in metrics are most useful alongside a team's existing Git and project management data.